**Q: We're moving our file-editing agent from an earlier Claude model to a Claude 4 model. Can the text editor tool definition stay as it is?**

Change it along with the model. The text editor tool's versions on the Claude API are model-keyed, meaning the model you target decides which `type` you send. `text_editor_20250124` is for models earlier than Claude 4, and `text_editor_20250728` is for Claude 4 and later models. Your migration should therefore swap `text_editor_20250124` for `text_editor_20250728`.

If you run old and new models side by side during the rollout, select the type per request from the model in use. In both versions the text editor is a client tool: Anthropic defines the schema, your application executes the calls, and no beta header is needed.